The portfolio analytics block of the `/pre-meeting` prep document, in Anthropic's Claude for Financial Advisors plugin, holds three reads: volatility and risk drivers, stress test impact, and allocation versus the closest model. According to the fictional Miller demo, on a real client these come from the advisor's portfolio analytics and risk platform and are folded in on the document's first pass. The sample describes its stress test as hypothetical, run on current holdings, and "not a forecast".